Prompt sizes, output limits and cost projections worked out on Claude Haiku 4.5 rest on token counts that don't carry over to its successor. Identical text takes about 30 percent more tokens under the newer tokenizer, with the exact amount varying by content. To keep those numbers accurate, a developer counts the prompts again, reconsiders each `max_tokens` setting (the limit on response tokens) and updates the cost estimates as part of moving to Claude Haiku 5.5.